Old PDFs and PowerPoint decks are static files, and some users want them as interactive web pages that work across devices. One way to get there without leaving the Claude chat is described in the Claude marketplace: existing PDF and PPTX files are rebuilt as web pages and handed back as multi-device links. The plugin whose listing makes this claim is Docfarm.